During a release freeze, Marcus doesn't want Claude Code to open any work items about schema changes. His reminders in the prompt get buried in long sessions, so he wants the item refused outright and Claude told why.

A `TaskCreated` hook, which Claude Code runs when a task is being created via the `TaskCreate` tool, can block the creation in two ways. If the hook exits with code 2, its stderr text becomes the message. If it returns a JSON decision, the `reason` value becomes the message:

```json
{"decision": "block", "reason": "Schema changes are frozen until the release ships"}
```

The outcome is the same on both routes. Claude Code deletes the task and returns the message to Claude as the tool's error. Because Claude reads that text, Marcus words it as a clear explanation of the rule that the task broke.